**I'm only getting 20 invites back from the Claude API even though we've sent way more than that. Is 20 a hard cap?**

No, 20 is only the default page size. On the List Invites endpoint (`GET /v1/organizations/invites`), the optional `limit` query parameter sets the number of items returned per page. Leave it out and you get `20`. You can set it anywhere from `1` to `1000`.

```bash
curl "https://api.anthropic.com/v1/organizations/invites?limit=1000" \
    -H 'anthropic-version: 2026-10-21' \
    -H "Authorization: Bearer $ANTHROPIC_API_KEY"
```

The real ceiling is 1000 invites in one page. If your organization has more than that, check `has_more` in the response, and when it is `true`, pass the response's `last_id` as `after_id` to fetch the next page.